**Unreadable stdin in `claude -p`**

A `claude -p` run, which is Claude Code working non-interactively, does not stop when stdin can't be read. One way this happens is that the process that launched Claude Code disconnects its end of the input. Claude Code responds by printing a warning to stderr, and it then carries on using the prompt supplied on the command line.